Under the suggested verification paragraph for Claude Sonnet 5.5 system prompts, four things count as a real check for code that can be run, built, or type-checked. Its opening sentence lists them:

```text
When you change code that can be run, built, or type-checked, run a real check that exercises the change before reporting it done: the project's tests, type-checker, or build, or the changed command itself.
```

The paragraph then rules out two things: a check of syntax alone, and a check command that failed to start.